**Does Zingage only backfill cancelled shifts, or has it ever booked new work on its own overnight?**

It has booked new work. Anthropic's case study on the Claude-powered platform tells of an agency owner who had recently lost her Director of Operations. She arrived one morning to find an overnight shift on the schedule that nobody on her team had added. A client had called after hours needing help, a call that would previously have gone to voicemail. Zingage answered, found a qualified caregiver, confirmed availability, and wrote the shift directly into the electronic medical record (EMR). The agency gained twelve new billable hours, and the owner wasn't woken up.